**Anrok plugin: nexus, jurisdiction and currency tools**

The Anrok plugin in the Claude marketplace provides three tools beyond those for transactions, certificates, filings, customers and products:

- `get_nexus_status`
- `list_jurisdictions`
- `get_currency_conversion_rates`

Nexus status is one of the six kinds of Anrok tax data that the plugin's listing says Claude can read once Anrok is connected. Jurisdictions and currency conversion rates appear in the listing through these tool names.